`thinking_delta` and `signature_delta` are the two delta types that build a thinking block, Claude's reasoning, in a Claude API stream. Text comes first, then exactly one signature, then the block closes:

```sse
event: content_block_delta
data: {"type":"content_block_delta","index":0,"delta":{"type":"thinking_delta","thinking":"Compare both orders, then add tax."}}

event: content_block_delta
data: {"type":"content_block_delta","index":0,"delta":{"type":"signature_delta","signature":"EqQBCgIYAhIM1gbcDa9GJwZA2b..."}}

event: content_block_stop
data: {"type":"content_block_stop","index":0}
```

Building the final message with the SDK's helper keeps each block's signature, which is the encrypted full thinking.